Anthropic's commercial terms provide that customer content is not used to train Anthropic's models by default. The default covers content from the Claude Team plan, the Claude Enterprise plan, the Claude Platform, and the API. For lawyers evaluating Claude, Anthropic describes being on commercial terms with this no-training commitment as part of the baseline expectation for legal technology.